# Worked Example: Paging Through a Large RBAC Group

An administrator at a Claude Enterprise organization wants every member of an RBAC Group. The tool is the Claude API endpoint `GET /v1/organizations/rbac_groups/{rbac_group_id}/members`, part of the RBAC Groups API that only Claude Enterprise organizations can use.

The first choice is page size. The optional `limit` query parameter sets how many items one page returns. Without it, the endpoint returns up to `20` per page, and any value from `1` to `1000` is accepted. The administrator picks 100:

```bash
curl "https://api.anthropic.com/v1/organizations/rbac_groups/$RBAC_GROUP_ID/members?limit=100" \
    -H 'anthropic-version: 2026-10-21' \
    -H "Authorization: Bearer $ANTHROPIC_API_KEY"
```

Suppose the response has `has_more` set to `true`. That boolean reports whether further results exist in the requested page direction, so the list is not finished. The response also carries `next_page`, a token string that can also be null. The administrator saves it as `NEXT_PAGE` and passes it back through the optional `page` query parameter, which takes the `next_page` token from the previous response:

```bash
curl "https://api.anthropic.com/v1/organizations/rbac_groups/$RBAC_GROUP_ID/members?limit=100&page=$NEXT_PAGE" \
    -H 'anthropic-version: 2026-10-21' \
    -H "Authorization: Bearer $ANTHROPIC_API_KEY"
```

Each later request uses the token from the response just before it. When a response comes back with `has_more` equal to `false`, no results remain in that direction, and the `data` arrays collected so far make up the group's membership.